An operations specialist asked for a small internal improvement long ago, and it still sits near the bottom of the engineering queue. She wonders whether AI tools ever get such neglected work finished.

The team at CRED, the Indian fintech platform, said this happened after it adopted Claude Code, Anthropic's command line tool that lets developers delegate coding tasks from their terminal. In Anthropic's customer story, the team explained: "Claude Code has empowered team members to independently drive projects end-to-end." It described the consequence as well: "initiatives that were previously lower on the priority list are now being taken up and completed faster, helping us accelerate delivery on work that might have remained on hold." By CRED's account, the cause was independence, since team members could carry a project from start to finish themselves. The story calls this perhaps the most significant effect.